Picture a company that processes protected health information (PHI), has no Legacy Zero Data Retention (ZDR), and has or needs a Business Associate Agreement (BAA). It puts the PHI workloads in an organization of their own and turns on HIPAA readiness there, a step that depends on having a BAA with Anthropic. A different Claude Platform organization, one in which not a single workspace holds PHI, is the correct home for Enterprise Frontier Safeguards (EFS), currently in beta.